**Getting Claude to track where it finds information**

To have Claude record which parts of a document its answer relies on, you change the structure of the document block in your Claude API message. Two additions are needed. One switches tracking on: the `citations` field with `enabled` set to true. The other supplies a name that people can read: the `title` field. Here is a Python block for a plain text source with both in place:

```python
{
    "type": "document",
    "source": {
        "type": "text",
        "media_type": "text/plain",
        "data": article_text,
    },
    "title": "earth_article",
    "citations": { "enabled": True }
}
```